The assistant-ui Managed Agents quickstart in Anthropic's claude-quickstarts repository renders each kind of session event according to its structure. An `agent.message` appears as streamed text. A `web_search` result is a structured list of sources, so it becomes source cards. An `edit` carries an `old_string`/`new_string` pair and is shown as a diff. A tool call under the `always_ask` permission policy leaves the session stopped and waiting for a click, which is what assistant-ui's approval gate displays.